The Security posture results endpoint in the Compliance API does not return everything about an organization's posture: its response omits some controls and some attestations. Controls are recommended settings or practices, and attestations are people's recorded statements about them. Because of these omissions, three views of the data can differ: the Security posture page in claude.ai Organization settings, the endpoint, and the Activity Feed that records attestation changes. A developer should not assume that the three always match.